# Code Review: A Script That Reveals a Tunnel Token

A pull request adds a shell step that reads a tunnel's connector token from the Claude API's Tunnels API and prints it:

```bash
curl https://api.anthropic.com/v1/tunnels/$TUNNEL_ID/reveal_token \
    -H 'anthropic-version: 2026-10-21' \
    -H "Authorization: Bearer $ANTHROPIC_API_KEY"
```

**Comment 1: wrong method.** With no `-X POST`, curl sends GET. The Reveal Tunnel Token endpoint is a POST endpoint, and the choice is deliberate: it keeps the token out of intermediary access logs. Add `-X POST`, along with `Content-Length: 0` because the request has no body.

**Comment 2: missing beta header.** The Tunnels API is in research preview and requires `anthropic-beta: mcp-tunnels-2026-06-22`. Please also leave a note beside the call saying that this API may change without a deprecation period, so that whoever maintains the script knows to expect changes.

**Comment 3: the output is a secret.** The response includes a `tunnel_token` string, the connector token used to run the tunnel, which is to be treated as a credential. As written, curl prints the response into the job's output, where anyone reading the log would see it. Capture the response in a variable instead.

The revised step:

```bash
response=$(curl https://api.anthropic.com/v1/tunnels/$TUNNEL_ID/reveal_token \
    -X POST \
    -H 'Content-Length: 0' \
    -H 'anthropic-version: 2026-10-21' \
    -H 'anthropic-beta: mcp-tunnels-2026-06-22' \
    -H "Authorization: Bearer $ANTHROPIC_API_KEY")
```

Approved, provided that later steps never echo `$response`.